**Code review question: are these two Claude API tool definitions equivalent?**

```json
{"name": "bash", "description": "Run a shell command",
 "input_schema": {"type": "object", "properties": {"command": {"type": "string"}}, "required": ["command"]}}
```

```json
{"type": "bash_20250124", "name": "bash"}
```

*A teammate says the name is what matters, so both should give us Anthropic's bash tool.*

They are different tools. The first definition is an ordinary user-defined tool that happens to be called `"bash"`, and it does not have the built-in bash tool behavior. Only the second one, which declares the Anthropic-defined type `bash_20250124`, gets that behavior. If your team wants the built-in tool, use the second form and delete the hand-written schema: the bash tool's input schema is built into the model, and an `input_schema` must not be passed with it.